**Q: Coming from older integrations: `messages` only takes user and assistant turns, so operator instructions have to be rewritten into the top-level prompt. Still true?**

Not on Claude models that accept system messages. On those, the Claude API takes a `role: "system"` entry inside the conversation, and Claude treats it as coming from you, the operator:

```json
{
  "role": "system",
  "content": "Plan mode is off. You can edit files."
}
```

This is the way to change instructions while the top-level system prompt remains the same on every request. Holding that prompt steady matters on models with preserved thinking, such as Claude Fable 5.1, where a changed prompt can invalidate later thinking and cause a 400 error. Confirm that your model accepts system messages first, and place the message after the newest user message.